A beekeeping logbook assistant on Claude Sonnet 5.6 rewrote an old hive note in one chat. That chat now gets a 400 error from the Claude API saying a thinking block `is bound to a different conversation`.

The block failed the prefix check, which the API reference calls the conversation check. It compares `system`, `tools`, and the earlier messages with what was recorded when Claude produced the block.

To recover, send `"drop_block"` on that conversation's later requests so the API drops the invalid blocks. The setting needs a beta header, and sending it with thinking off is itself a 400 error. In the Python SDK:

```python
response = client.beta.messages.create(
    model="claude-sonnet-5-6",
    max_tokens=16000,
    thinking={
        "type": "adaptive",
        "block_binding": {"prefix_mismatch_behavior": "drop_block"},
    },
    messages=messages,
    betas=["thinking-binding-controls-2026-08-01"],
)
```

Dropping thinking has a cost, so apply it to the affected chat only. Don't send it on all conversations to hide errors.